A writing assistant known for a friendly manner might sound different after a switch to Claude Sonnet 5, since prose style on long-form writing can shift between models. The step to take is re-evaluating the style prompts, meaning the instructions that define the product's voice, against the new baseline. For warmth, a Claude API prompt for Claude Sonnet 5 can say: "Use a warm, collaborative tone. Acknowledge the user's framing before answering."